**Q: We already use OpenTelemetry across our services. Do I have to wrap every Claude call in my own span when using the Anthropic Python SDK?**

You don't need a manual wrapper to get request spans. The Anthropic Python SDK supports OpenTelemetry tracing: once your application registers an OpenTelemetry tracer provider, the SDK emits a span for every request that it sends. A span is the trace record of one operation, here a single request from the SDK.

The condition is the registration. Your application has to register the tracer provider, and the SDK's spans follow from that. You can then send those spans to your observability platform.